`ContentBlockParam.ofText(...)` and `ContentBlockParam.ofDocument(...)` wrap the two halves of a PDF question in the Claude Java SDK: the instruction and the document. The document is a `DocumentBlockParam`, whose `.title(...)` may be omitted. Both wrapped blocks go into a single user message through `.addUserMessageOfContentBlockParams(...)`.

```java
DocumentBlockParam doc = DocumentBlockParam.builder()
    .source(Base64PdfSource.builder().data(base64String).build())
    .title("My Document")  // optional
    .build();

// on MessageCreateParams.builder()
.addUserMessageOfContentBlockParams(List.of(
    ContentBlockParam.ofDocument(doc),
    ContentBlockParam.ofText(TextBlockParam.builder().text("Summarize this").build())))
```